**My document won't fit in one prompt. Is contextual retrieval off the table?**

*I thought the technique required sending Claude the entire source document with every chunk, and mine is far too long for that.*

You can still use it. Contextual retrieval has Claude write a short snippet that situates each chunk within its document, and the basic version does send the full document. When the document is too large for a single prompt, you supply a reduced set of context instead. A selection of chunks, namely a few from the start of the document plus those just before the target chunk, takes the place of the full text. That smaller input gives Claude enough information to produce meaningful context, and it avoids overwhelming the prompt with the entire document.